**Architecture decision record: keep-tail compaction stays as it is**

**Status:** accepted, recorded as *measured and decided*

**Context.** Our tutoring app calls Claude Fable 5.2 on the Claude API. When a session grows long, the client summarizes the older turns and keeps the recent ones verbatim (keep-tail compaction). Claude Fable 5.2 has preserved thinking, which ties each `thinking` block to the `system` prompt, `tools` and messages sent before it. Replacing the older turns changes that prefix, so retained blocks fail the check.

Keep-tail compaction and background compaction have an append-only form only with the `compact-2026-09-04` beta (on-demand compaction), which we do not use. Without it there is no natural rewrite, and the outcome is a decision backed by a measurement.

**Options for `prefix_mismatch_behavior`.**
- `"error"` fails the request. It suits systems where any mismatch is a bug, and it must stay out of production while a measured cause is unfixed. Compaction is exactly such a cause.
- `"drop_block"` loses the reasoning after the edit point and keeps serving. It is a stopgap.

**Decision.** We set `"drop_block"` explicitly under the header. We measured the reasoning that compaction costs, and the migration report lists that figure beside the setting so that nobody reopens the question from scratch.

**Consequences.** We log `input_transformations`; had we chosen `"error"`, we would log the 400s. The production alert triggers on a conversation's first `prefix_binding_mismatch` entry and ignores the entry count, since one stale block fails again each time it is replayed.